A conference organizer needs a short, accurate introduction for a speaker who leads AI at a company where people build software without coding experience. The speaker is Michele Catasta, President & Head of AI at Replit, and Anthropic's Problem Solvers page gives the outline of his career.

At 16, Catasta set out to make software open to everyone. A decade of research at Stanford and Google followed, spent training state-of-the-art models, all in service of that goal. He then joined Replit, where anyone can take an idea and build it in natural language; the page calls him a pioneer in agentic building. His title matters for the introduction: the page lists five of its six featured leaders as co-founders, while Catasta is listed as President & Head of AI.